Viewing another participant's screen share in the Zoom Video SDK for Windows does not go through `user->GetShareCanvas()`, and the Zoom plugin's guide in knowledge-work-plugins flags this point as critical. The correct route checks that `action->getShareStatus()` equals `ZoomVideoSDKShareStatus_Start` and then subscribes:

```cpp
action->getShareCanvas()->subscribeWithView(hwnd, aspect);
```

Here `action` is an `IZoomVideoSDKShareAction*`, and it arrives as the last argument of the `IZoomVideoSDKDelegate` callback `onUserShareStatusChanged(pShareHelper, pUser, pShareAction)`.